A nonprofit staff member who cannot yet connect their main work tool to Claude needs to know what to ask an admin to switch on. One who can connect it needs the steps, and both may want to see the difference a connected tool makes. All three points are on the agenda of the Anthropic webinar titled "Claude for Nonprofits: A Staff Guide to Making Claude Useful on Day One".